**I build tooling for a team of analysts. A colleague told me the Code w/ Claude 2026 session on financial crime and Claude Cowork had nothing about getting things into production. Is that right?**

No, production deployment was one of the advertised subjects. The Code w/ Claude 2026 session "Fighting financial crime with Claude Cowork" listed four topics: in-house MCPs, MCP gateways, evals (short for evaluations), and deploying critical workflows in production for analyst teams. The last of those matches your situation directly, since it names both production deployment and analyst teams. All four topics sat under the session's broader theme, which was using Claude Cowork to optimize high-stakes workflows and fight financial crime.